**Q: I've got a file ID and I'm a bit lost. How do I get the actual contents rather than just info about the file, and is it different for a Google Doc?**

It is different. The google-drive-api skill in Anthropic's claude-tag-plugins repository describes both routes in the Google Drive API v3. By itself, `GET /files/{fileId}` returns metadata and takes the params `fields`, `supportsAllDrives` and `acknowledgeAbuse`. Adding `?alt=media` makes it download the binary content. A Google Workspace file such as a Doc can be converted to another format with the export endpoint, where `mimeType` is required:

```
GET /files/{fileId}?alt=media
GET /files/{fileId}/export?mimeType=application/pdf
```

Keep in mind that export has a maximum of 10 MB.